**I expected `client.Beta.Environments.Get(ctx, id)` to be the whole call. Why does every Managed Agents environment example in Go have an extra argument?**

That last argument is a params struct, and these methods take one even when you have nothing to put in it. In the Anthropic Go SDK, `Get`, `Archive` and `Delete` on `client.Beta.Environments` each accept three things: a context, the Claude Managed Agents environment ID, and a struct specific to the method. An empty literal is fine.

`List` is the exception. It has no ID argument, so it receives just the context and its own params struct.

```go
env, err := client.Beta.Environments.Get(ctx, environment.ID, anthropic.BetaEnvironmentGetParams{})
_, err = client.Beta.Environments.Archive(ctx, environment.ID, anthropic.BetaEnvironmentArchiveParams{})
_, err = client.Beta.Environments.Delete(ctx, environment.ID, anthropic.BetaEnvironmentDeleteParams{})

environments, err := client.Beta.Environments.List(ctx, anthropic.BetaEnvironmentListParams{})
```